A physician-scientist wants a better treatment for the illness he sees in clinic, and colleagues keep asking whether he is "a gene therapy person" or "a small molecule person." He does not mind which route works. The Parameter Fixation Strategy reference in Anthropic's bio-research plugin calls this stance fixing the application, the application being the practical use or goal of a project.

According to the reference, it is good for a scientist with a specific translational goal. The system and the tool float, so they can change as the work develops, and this enables trying multiple approaches and testing in different models. Its example is: "I want to treat disease X; I'm open to any validated approach".

He writes the treatment goal down as his one fixed parameter and keeps both the model and the method open, provided the approach is validated.